Halfway through each mock interview, a job-practice app switches from warm-up questions to hard technical ones. Its developer has thinking turned off for the whole chat and tries to make the model work harder at the switch, by raising the effort level from that message onward. The Claude API rejects the turn with a 400 `invalid_request_error`.

What the app attempts is a per-message effort change: a message in the conversation sets `output_config.effort` to a new level. On a model that enforces the rule, effort cannot move to another level while thinking is off, and that includes `"between_tools"` on Claude Sonnet 5.5. The error message names two ways out: keep the level already in effect, or enable thinking.

The developer can run the entire interview at one level and remove the change. The alternative is adaptive thinking, by omitting `thinking` or sending `{"type": "adaptive"}`.